**Q: We raised the Claude apps gateway's drain timeout on Cloud Run, and streams still end about ten seconds into a shutdown. Is the setting broken?**

The setting isn't at fault, because the platform sets that cap. Cloud Run stops an instance 10 seconds after `SIGTERM`, so open streams get at most 10 seconds there, whatever `CLAUDE_GATEWAY_DRAIN_TIMEOUT_MS` says. That variable sets the drain window, the time that the Claude apps gateway (v2.1.274 or later) gives in-flight requests and streams to finish, 25 seconds by default.

Amazon ECS on Fargate has a cap too, though a higher one: `stopTimeout`, its grace period, allows at most 120 seconds. The grace period must be at least 5 seconds longer than the drain window, so a value such as `110000` milliseconds fits under that cap.